Parallel Claude Code sessions, each a full instance working its own task, have a short list of requirements in Anthropic's AI-native SDLC playbook. They need a CLAUDE.md, since all sessions read that file, and a git repository, since isolation comes from worktrees. Permission settings must be tuned so sessions are not waiting on approval prompts for commands the organization considers safe. The feedback loop from Stage 4: Test also helps, because a session that can verify its own work needs less supervision. The engineer's job, the playbook says, shifts to orchestrating, and eventually to building and monitoring loops.